A family-history site stores each uploaded Russian letter in two columns: the Cyrillic transcription, and a Latin-letter spelling generated for search. When the developer added summaries with Claude Opus 5.6, the Latin column was the one already wired into the code, so that is what gets sent.

The request should use the other column. For optimal multilingual results, Claude Opus 5.6 and the other Claude models should receive text in its native script, not a transliteration, which is a respelling in another alphabet. Claude processes most world languages that use standard Unicode characters.

The developer puts the Cyrillic transcription into the user message of the Messages API call and leaves the Latin version for the search box. Stating in the system prompt that the letters are Russian, and which language the summary should be in, further improves reliability.